A freelance web developer, Idris, finishes a client's site late at night and types, "We're done, please close this session." Claude doesn't end it at once, and he is curious why there is an extra step.

Claude Code has a built-in tool called `EndConversation` that ends the session. It is used in two situations. One is when you ask Claude to end the session and then confirm, which is Idris's case: the request alone is not enough, and his confirmation completes it. The other is rare cases of sustained abusive input, where the session can be ended as well. To close out his work, Idris asks Claude to end the session and then confirms, and the `EndConversation` tool ends it.